**Q: Our pilot of Claude Security went well and five more teams want in. As an admin, how do I control who can spin up Projects and who gets oversight across all of them?**

Use custom roles. Admins configure capabilities in custom roles to decide which RBAC (role-based access control) roles can create Claude Security Projects, and who can view, triage, or manage all Projects. You might allow team leads to create Projects while a central security group can triage across all of them. This control is separate from the Share button inside a single Project, which gives specific members the Full, Triage, or View role on that Project. Every new user needs a seat that includes Claude Code. Claude Security is a beta feature for Claude Enterprise accounts.